**What goes in the params of an MCP cancel notification?**

In the Model Context Protocol (MCP) specification version 2026-07-28, the `notifications/cancelled` notification carries a params object called `CancelledNotificationParams`. It has one required field and two optional ones:

```ts
interface CancelledNotificationParams {
  _meta?: NotificationMetaObject;
  requestId: RequestId;
  reason?: string;
}
```

You must supply `requestId`, typed `RequestId`, which identifies the request being cancelled. You can add `reason`, a plain string, or leave it off. The `_meta` field is also optional and has the type `NotificationMetaObject`, inherited from `NotificationParams`. A minimal valid params object therefore contains nothing but `requestId`.